No follow-up user message is needed to get an agent moving on an outcome in Claude Managed Agents (beta). An outcome describes the end result and includes a rubric for grading it, and delivering that definition to the session is itself the trigger. Work starts on receipt of the event that carries it, whose type is `user.define_outcome`.